Late on a Friday, Elena, the sole IT administrator at a small design studio, wants to remove one leftover key configuration from a terminal without writing any code. Her studio uses the Claude API directly at `api.anthropic.com`.

The Delete External Key endpoint can be called with curl. She sets `EXTERNAL_KEY_ID` to the ID of the External Key and `ANTHROPIC_API_KEY` to her API key, which is sent as a Bearer token in the `Authorization` header:

```bash
curl https://api.anthropic.com/v1/organizations/external_keys/$EXTERNAL_KEY_ID \
    -X DELETE \
    -H 'anthropic-version: 2026-10-21' \
    -H "Authorization: Bearer $ANTHROPIC_API_KEY"
```

On success she receives an object whose `type` is `"external_key_deleted"`. If any workspace still references the config, the Claude API rejects the request instead.